**Which organizations can write default Claude Code managed settings through the API**

Only Claude Enterprise organizations can update their default Claude Code managed settings with `POST /v1/organizations/claude_code/managed_settings/rbac_group_default`. The reason is that this Claude API endpoint belongs to the Claude Code Managed Settings API, which is offered to Claude Enterprise alone and currently has beta status. Requests opt in with the header `anthropic-beta: ce-claude-code-managed-settings-2026-10-06`, and the endpoint answers `404` when that header is missing or the calling organization has not been enabled for the beta.